A gateway key's value stays out of the settings file of a self-hosted Claude Managed Agents server. For a model gateway that takes a single long-lived key under `provider: gateway`, store the key in an environment variable and tell the server only what that variable is called:

```yaml
inference:
  credentials:
    supplier: env
    env: { var: LLM_GATEWAY_KEY }
```

As written, this makes the server present the key as `Authorization: Bearer <key>`. If your gateway reads `x-api-key` instead, add `send_as: { header: x-api-key }` to the same `inference.credentials` block.